A flower-delivery shop with a PHP backend wants to log every time its order-assistant session hits trouble and tries again. The developer filters sessions by the `rescheduling` status, and the filter never returns anything. On a self-hosted Claude Managed Agents server that result says nothing about retries, because the `rescheduling` status never appears there and a session stays `running` while it retries.

The signal is in the session's events. The shop should watch for `session.error` events and check their retry status: the type `retrying` marks a retry in progress. In PHP and Java the field is named `retryStatus`, in C# and Go it is `RetryStatus`, and otherwise it is `retry_status`.